Whether a Claude model's retirement date affects an application depends on where the model is called. Traffic through Amazon Bedrock or the Google managed version of Claude Models on Google Cloud follows timelines set by those platforms. Calls through Microsoft Foundry, Claude Platform on AWS, the Anthropic managed version of Claude Models on Google Cloud, or the Claude API fall under Anthropic's deprecation and retirement statuses and dates.